To get from a rough location idea to something that can be run, shared and launched, one suggested route begins inside Claude, where the idea is explored on an interactive map, and continues in Claude Code, where it is turned into the finished thing. This path from Claude to Claude Code is the workflow proposed on the Claude marketplace page for the Mapbox connector.